Reuse is allowed, but it takes a configuration change. A team whose workers currently poll for work from the hosted Claude Managed Agents service, as part of a self-hosted sandbox setup, can keep those workers when it installs its own server. The required step is pointing them at the self-hosted Claude Managed Agents server, which has its own database and workers, separate from the hosted service.